**Are a remote server's tool definitions retained, or only the results?**

Both are. When Claude works with a remote Model Context Protocol (MCP) server from the Messages API, the definitions of the server's tools and the results of running them count as data exchanged with the server, and Anthropic keeps that data according to its standard data retention policy. An organization with a zero data retention (ZDR) arrangement gets no exception here, because the beta feature involved, the MCP connector, isn't covered by ZDR.